Wanting to know how full his session is, a backend engineer named Oskar has been guessing from how far he has to scroll. A colleague tells him to run this command in Claude Code instead:

```
/context
```

The output includes a line of the form `Context exceeds the ...-token limit by ... tokens`, with numbers where the dots are. Oskar isn't sure whether that is a status note or a fault.

Claude Code classes this line as a request error, the same group that holds `Prompt is too long` and `Context limit reached · /compact or /clear to continue`. The first number is the token limit, and the second is how many tokens the context runs over it. The line appears in `/context` output, so Oskar can read the size of the overage there rather than estimate it.